Organization Admin and `roles/claude.admin` are the two roles that permit attaching a customer-managed key (CMEK), the key in your own key management service that Anthropic uses to encrypt your data. Which one you need depends on the platform. In the Claude Console in general, the person attaching the key must be an Organization Admin. Claude Models on Google Cloud (Anthropic managed) is the exception, where `roles/claude.admin` takes the place of Organization Admin. Apart from the role, the organization needs access to customer-managed keys.